**We found that our gateway was rewriting the provider's thinking-block error, and one user's conversation failed on every message. I assume that conversation is permanently broken and they have to start over?**

No, they can keep it. In Claude Desktop on third-party (3P) with an LLM gateway, this failure comes from the gateway changing the status code or the error body of the provider's error, such as one saying that a thinking block is `bound to a different conversation` or that its signature is invalid. Change the gateway so it forwards that error unchanged. After that, the next message the user sends in the same conversation goes through.